Samuel was asked to enable Claude Enterprise only for his retailer's customer support team, and he went straight to the settings without knowing what a good outcome would be. The first move in a Claude Enterprise rollout is to write a rollout objective, before touching settings. A useful objective has two halves: what success looks like, and any constraints particular to the company or its teams. A narrow mandate like Samuel's does not shorten the list of decisions. Whether the aim is broad transformation, one team, one workflow or a commitment leadership has already made, the same five apply: Structure & Identity, Access, Governance, Spend and Visibility. Samuel writes both halves down, then holds each decision against them.